Project sharing in Claude is available on Team and Enterprise plans. A project holds reusable files and instructions, and sharing it lets teammates, such as a marketing team's channel leads, write from the same files. Everyone the project is shared with can open those files. For that reason, leave out anything embargoed that those people shouldn't see yet.